After the tools of a flagged support triage agent have been changed and its sessions handled, one item remains on an administrator's list in a Claude Managed Agents risk detection investigation. Anything still tied to the version that existed before the fix has to be updated too. Two kinds of things fall into that group: coordinators that pin the agent's old version, and clients that pin it.